**How to trial Claude Opus 5.5 on your own work**

Anthropic's November 12, 2026 article on Claude Opus 5.5 treats each new model as a reason to retest what you hand to Claude, and it names four tasks to try first.

1. **Request the finished file.** Ask for the spreadsheet or document itself, not an outline to build from. Anthropic says that more often than not Opus 5.5 gets there in one pass. John Ruelas, a staff software engineer at Ramp, reported that a design spec "came out usable with very minimal edits." He also said that Opus 5.5 "writes like a good colleague, and follows our writing rules," and that he preferred its rewrite of one of Ramp's prompts to his own version.
2. **Give it a long plan, report, or deck to check.** Ask for mistakes and inconsistencies. Anthropic's example is a chart in a deck that doesn't match its source data.
3. **Pose a research question with no set answer.** Have it gather sources and write a memo, report, or deck. In an internal Anthropic test, Opus 5.5 reported on a company's quarterly performance using only a saved web snapshot where the earnings release was hard to find. An automated grader failed any report containing even one invented figure or quote, and 16 of 18 reports passed across effort settings.
4. **Try visual work.** Prototyping an interface, building a website, and illustrating a concept are the suggested uses.

When a trial falls short, raise the effort setting, which makes the model think longer at greater cost, before you change models. Anthropic gives this advice for every Claude model. Moving up a model is the next step when Claude had the context, clearly tried, and was still wrong.